A small-business bookkeeper has a vendor registration PDF whose boxes already accept typed input, and he asks what happens between handing it over and getting a completed copy back. In the pdf skill of the research-agent demo (anthropics/claude-agent-sdk-demos), FORMS.md lays out four stages for a PDF with fillable fields. Claude extracts the field information to a JSON file, converts the pages to PNG images and studies them to determine what each field is for, writes a `field_values.json` file with the values to enter, and runs a script that produces the filled-in PDF. The scripts, run from the directory that holds FORMS.md, are:

```
python scripts/extract_form_field_info.py <input.pdf> <field_info.json>
python scripts/convert_pdf_to_images.py <file.pdf> <output_directory>
python scripts/fill_fillable_fields.py <input pdf> <field_values.json> <output pdf>
```

FORMS.md requires the stages in that order.